**`max_list_cost` on a Managed Agents session**

`max_list_cost` is the field inside a session's `budget` that sets the spending cap in Claude Managed Agents (beta). It holds a `currency` and an `amount`, and the amount is a string counted in cents, so `"1000"` with `"USD"` means $10. The budget has type `"limit"` and goes to `client.beta.sessions.create` in the Anthropic Python SDK.

```python
# client = anthropic.Anthropic(); orchestrator and env were created earlier
session = client.beta.sessions.create(
    agent=orchestrator.id,
    environment_id=env.id,
    budget={"type": "limit", "max_list_cost": {"currency": "USD", "amount": "1000"}},
    betas=["managed-agents-2026-04-01"],
)
```